**Finding out which tier a Claude API request used**

A developer who logs Claude Messages API responses may want to record whether each request ran on the priority tier, the standard tier or the batch tier. The returned Message carries that information as one of the strings `"priority"`, `"standard"` or `"batch"`, and it can hold null instead of a string. Look for it next to the token counts in the `usage` object, under the name `service_tier`.